A product marketer has drafted a launch post for LinkedIn that begins "Excited to announce our new feature!" and promises to "change the way sales teams work." She suspects it sounds like everyone else's post. Tribe AI's Brand Voice plugin for Claude Cowork covers this case in the before/after examples of its brand-voice-enforcement skill, written for a fictional B2B SaaS company.

The rewritten post applies four voice attributes. Data-driven means it opens with a statistic, that the average sales rep spends 4.2 hours/day on tasks that don't close deals. Confident means it cites specific research: 50,000 activities across 200 teams. Innovative means it describes what is new without hype. NOT hype-driven means the sweeping promise is replaced with measurable outcomes. The numbers are illustrations, so the marketer substitutes data from her own brand guidelines and context.